**I'm on a big refactor with Claude Code and the context keeps getting compacted. Does Claude's to-do list get wiped each time? What about when I quit and come back?**

Compaction leaves it alone. In sessions that have the task-tracking tools, items on the Claude Code task list (Claude's checklist of pending, in-progress, and complete steps) carry over across context compactions, which helps Claude stay organized on a larger project like yours.

The display state can come back too. Suppose you expanded the list with `Ctrl+T` and left it that way. The next time you launch into a session that still has tasks, for example with `--resume` or `--continue`, Claude Code shows the expanded view again:

```
claude --continue
```